# Code review: a new action template for the email-agent demo

This review covers a TypeScript action template proposed for the email-agent demo in anthropics/claude-agent-sdk-demos. A template defines a one-click chat operation through a `config` object and a `handler` function. The comments apply the demo's Actions Specification (v2).

```typescript
// agent/custom_scripts/actions/send-email.ts
export const config: ActionTemplate = {
  id: "send_email",
  name: "Send email",
  description: "Sends an email",
  icon: "🚀",
  parameterSchema: {
    type: "object",
    properties: {
      invoiceNumber: { type: "string", description: "Invoice" }
    },
    required: []
  }
};
```

**Too generic.** The author needs this action to chase overdue ACME Corp invoices. Templates should fit the user's own workflows, vendors, customers and processes, so `send-payment-reminder-to-acme` is the right scope and `send-email` is not.

**Naming.** Use the verb-noun-context format. Names such as `forward-bugs-to-engineering`, `archive-old-newsletters` and `summarize-ceo-weekly-updates` follow it, while `send-email` stops before the context.

**Schema.** Parameters are validated against `parameterSchema` before execution:

```typescript
const validation = validateParams(params, template.config.parameterSchema);
if (!validation.valid) {
  return {
    success: false,
    message: `Invalid parameters: ${validation.errors.join(", ")}`
  };
}
```

The reminder needs an invoice number, yet `required` is empty. Change it to `required: ["invoiceNumber"]` so the schema states that need.

**Documentation.** Parameter schemas should be documented clearly, with examples. "Invoice" says too little, and a description such as `"Invoice number, for example INV-2024-001"` shows the expected value.

**Tests.** None came with this change. Handlers should be tested thoroughly with edge cases and with real user data, so please add both before the template is merged.